To save storage, a Java marathon-coaching app swaps a runner's whole chat log for the condensed version whenever Claude stops to hand one back. One runner's coach suddenly knows nothing about months of training.

The app uses threshold compaction, the Claude Messages API beta (`compact-2026-01-12`) that summarizes older context into a `compaction` block, with `pause_after_compaction` enabled. The API pauses even when it has no summary to give, either because it wrote none or because safeguards blocked it. The block then arrives empty, and the application has to keep its original messages when it continues.

The empty value to test for depends on the language:

| Language | Empty `content` |
| --- | --- |
| JSON | `null` |
| Python | `None` |
| Ruby | `nil` |
| Java | `Optional.empty()` |
| Go | `""` |

C# and Go name the field `Content`. The coaching app should check for `Optional.empty()` before discarding any history.